Priya runs the backend for a small travel-booking site, and one of its integrations is going on hold for a few weeks. She wants its credential to stop working during the pause, but she expects to need the same credential when the project resumes.

Anthropic's beta Organization API has an endpoint for this, Disable API Key. It turns an API key off until it's enabled again, so the shutdown is temporary. Priya puts the key's ID in the path:

```
POST /v1/organizations/api_keys/{api_key_id}/disable
```

When the integration comes back, the matching Enable API Key endpoint turns the disabled key back on:

```
POST /v1/organizations/api_keys/{api_key_id}/enable
```

Disabling suits her because it is reversible. The separate revoke endpoint turns a key off for good and can't be undone.